After a two-day hackathon at a fintech company, an organizer asks for a recap of how much Claude was used during the event. The developer's script downloads months of events and discards nearly all of them in a loop.

The Compliance API Activity Feed can do the narrowing on the server. It filters by organization, by actor, by activity type (there are hundreds of distinct types), or by a time window on `created_at`. The window is written with dotted sub-parameters: `created_at.gte` and `created_at.gt` set the lower bound, while `created_at.lte` and `created_at.lt` set the upper one.

```bash
curl --fail-with-body -sS -G \
  "https://api.anthropic.com/v1/compliance/activities" \
  --data-urlencode "created_at.gte=2026-04-09T00:00:00Z" \
  --data-urlencode "created_at.lt=2026-04-11T00:00:00Z" \
  -H "x-api-key: $ANTHROPIC_COMPLIANCE_ACCESS_KEY" \
  -H "anthropic-version: 2026-10-21"
```

This request covers April 9 and 10. The key needs the `read:compliance_activities` scope.